"Is this something our company plan can use, or is it only for people working on their own?" Priya, an IT administrator at an architecture firm, got that question from a project lead who wanted to hand Claude longer pieces of work. The firm is on a Claude Team plan and is weighing a move to Enterprise.

Her answer can be yes in both cases. Claude Cowork, which lets people collaborate with Claude on shared workspaces and long-running tasks, can be used on Team and Enterprise plans. The firm's current plan and the one under consideration are both covered. For guidance written for those two plans, Priya should read "Use Claude Cowork on Team and Enterprise plans" in the Claude Help Center.